Claude for Excel, the add-in that puts Claude inside Microsoft Excel, is exposed to prompt injection through external files. A prompt injection is a hidden instruction in a file that tries to trick Claude into taking unintended actions. Downloaded templates, vendor files, and data imports are examples of external files that can contain one, and the add-in should be used only with trusted spreadsheets.